**How well does asking for progress updates work?**

Asking for progress updates means adding system prompt text that has Claude Opus 5.6 state its plan in a sentence or two before starting, then post short updates at major steps. In Anthropic's testing, the instruction worked dependably: the model shared its plan ahead of its tool calls. The price was about 10 percent more output tokens. The technique is intended for agentic coding, where this model can otherwise begin calling tools first.